`"agents"` in the `strictPluginOnlyCustomization` array locks the agents surface of Claude Code, and it can be set only in managed settings. With it in place, Claude Code stops loading agents from `~/.claude/agents/`, `.claude/agents/`, and `--add-dir` directories. Built-in agents, agents in the managed policy directory, and agents from plugins keep loading, apart from skills-directory plugins, the plugin folders users keep under `~/.claude/skills/` or `.claude/skills/`.

```json
{
  "strictPluginOnlyCustomization": ["agents"]
}
```